**Keeping a conversation cached for an hour without block markers**

Suppose a user of a Claude API chat app replies after 20 minutes. An entry written with the default 5-minute lifetime would have expired in that gap if nothing read it. The longer lifetime does not require switching to per-block markers: the system-placed breakpoint can carry a 1-hour TTL (time to live). To get it, add `ttl: "1h"` to the request's top-level `cache_control` field, the setting that turns on automatic caching on supporting models and platforms.

```json
"cache_control": {"type": "ephemeral", "ttl": "1h"}
```